**Asking a follow-up question about an answer built in several requests**

A reader wants to ask about a tutorial that Claude produced over multiple requests. The conversation history should show that tutorial as a single `assistant` message: earlier blocks first, then the `content` of the response that ended the turn (at `end_turn`, for instance). The follow-up goes in as a new `user` message, and the request carries no token:

```json
"resumption": { "type": "enabled" }
```

One exception applies. A response with the rare `schema_enforcement_failed` is thrown out, not added to the history. This is how Resumable Messages, in beta on the Claude API with the header `resumption-2026-10-08`, hand over to the next turn.